**How `trade-study-report` treats `regeneration_failed` and `skipped`**

`regeneration_failed` and `skipped` are two values of the `status` field on a row of the variant manifest, the table of design variants used in the claude-for-manufacturing plugin. The variant manifest contract gives both the same handling. The `trade-study-report` skill lists the row as an unevaluated option, excludes it from the ranking, and says that it was excluded. The contract classes this as degrading behavior, not blocking.